**Recovering from refusals when calling Claude on Microsoft Foundry**

On Microsoft Foundry, retrying a refused Claude request is the client's job. Either adopt client-side fallback or build a retry of your own. The reason is that Foundry lacks the feature that would perform this retry on the server and hand back one response. That feature is server-side fallback, a beta configured with the `fallbacks` request field, and a Foundry request that includes the field gets a 400 `invalid_request_error`.